**We route some turns to a different Claude model and add a tool only when it's needed. Is either of those cache-safe?**

Neither is. They are the only two kinds of change that force a full prompt-cache rebuild on every Claude model: switching the model, and adding, removing or reordering the top-level tool definitions. Both wipe the tools, system and messages caches together. Other changes are generally cheaper; a new `tool_choice`, for instance, costs only the messages cache. One model-specific case comes close: a `thinking` or `effort` change also invalidates all three caches on models that render the thinking configuration ahead of tools and system. For adding or removing tools, supported models offer a beta alternative, `tool_addition` / `tool_removal` blocks inside `messages[]`, which preserves the cache.